Before a team demo, Owen, a solutions engineer at a pet supplies retailer, is writing a cheat sheet of what Claude can call once the company's catalog is connected. He already has the attribute and grid view tools covered and needs the rest.

The Merchkit plugin for Claude lists these further tools in the Claude marketplace:

- create_entity
- get_entity
- list_entities
- update_entity
- list_variants
- get_references
- get_completeness
- list_channels
- list_events
- get_job
- list_jobs

Four of them work on entities (create, get, list and update), two on jobs (get_job and list_jobs), and one each on variants, references, completeness, channels and events. Owen can note beside create_entity and update_entity that, according to Merchkit, write tools preview the change and write nothing until the user confirms.